A comparable company spreadsheet fails its pre-delivery review if a formula audit turns up `#DIV/0!`, `#REF!` or `#N/A`. The same review confirms a current "As of [Date]" stamp, clear labels showing whether figures are in millions or billions, and sanity checks showing logical margins and reasonable multiples. These four items are part of the output checklist that Claude follows in comps-analysis, a skill in Anthropic's financial-services GitHub repository.